"Generalization-gap trajectory" is what the `/claude-api hillclimb` workflow calls the pattern formed by the train and test columns of its per-round table. The workflow improves a Claude-powered app against a fixed eval over several rounds. Train covers the cases read while proposing changes, and test covers the cases held out. With both scores side by side for each round, a reader can follow whether they move together. If they diverge round over round, the final report states that divergence explicitly.